In Claude Managed Agents, currently in beta, "session" names one instance of an agent operating inside an environment. The session does not define either of those resources. The agent and the environment are each created separately, and the session holds a reference to both. What the session contributes is continuity: it maintains the conversation history across multiple interactions, so the record of earlier exchanges stays with the session from one interaction to the next.